**Why is there no "closed" event for a finished survey?**

*Our in-app survey in Claude ended last week on schedule. I expected a close event in the compliance activity feed and found nothing.*

No event is written in that case. The Claude Compliance API's `GET /v1/compliance/activities` records `claude_survey_closed` only when an organization admin closes an in-app survey ahead of its end date, which stops the collection of responses. A survey that runs until its end date and stops by itself leaves no record of ending. So a missing `claude_survey_closed` activity doesn't mean the survey is still open. When the activity does appear, its `survey_id`, a tagged ID such as `"srvy_01HX..."`, tells you which survey was closed early.